An astronomy group's agent processes telescope data in several session threads, parallel lines of work within one session. Watching the logs, the maintainer notices that tool calls queue up single file.

That is the default for `EnvironmentWorker`, the SDK worker for self-hosted Claude Managed Agents (beta). Its option `max_concurrent_calls` (TypeScript: `maxConcurrentCalls`; Go: `MaxConcurrentCalls`) limits how many of a session's tool calls run simultaneously, and it starts at 1. `None` (TypeScript: `null`; Go: `-1`) removes the limit.

Once the value is raised, calls from different threads overlap, so every tool must be safe to call concurrently. Calls within a single thread continue to run one after another. Sessions with async tools are the exception: there, only calls to the same built-in tool wait their turn, and `write` and `edit` are treated as one tool. The maintainer checks the group's custom tools for concurrency safety before raising the number.